**Combining mid-conversation system messages with prompt caching**

Mid-conversation system messages (`role: "system"` entries inside `messages`) and prompt caching are designed to work together in the Claude Messages API. Put `cache_control` on the last block that stays the same across requests. That can be the end of the top-level `system` field, the end of the tool definitions, or a stable point in the message history. Then append the system message after the breakpoint. It lies beyond the cached prefix, so the prefix hash is unchanged and the cache still hits.